Nobody at a bicycle-rental chain can say which wording of the instructions its repair-triage agent used last month. The setup is kept in a shared note that several people edit, and each shop's software copies from it at a different time.

An agent configuration in Claude Managed Agents replaces that note. It is what a session runs, and it gathers five elements into one definition: the model, the system prompt, the tools, the MCP servers and the skills.

Two properties address the chain's trouble. The configuration is reusable, so sessions started from every shop can run the same one instead of a private copy. It is also versioned, so a revised system prompt or a changed tool list belongs to a version of the configuration instead of being an untracked edit in a shared note.